A normal exit of a Claude Code self-hosted runner has one of three causes: the runner finished its sessions and drained, it reached its retire time, or it was told to stop. Restart the runner afterward so that the environment has capacity again. The exception is an on-demand runner, which is never restarted because its work order is single-use. Runners execute Claude Code cloud sessions inside your network, as part of self-hosted environments, which are in public beta on Team and Enterprise plans.